Reaching a host and receiving the secret for that host are separate permissions in Claude Managed Agents (beta). The environment must allow the domain, by `unrestricted` networking or by listing it in `allowed_hosts`, or a request with a substituted secret will not succeed. Which requests get the secret is set by `networking` on the `environment_variable` vault credential. A specific list is strongly recommended because it keeps the key from unauthorized hosts, as in this Python fragment:

```python
"networking": {"type": "limited", "allowed_hosts": ["api.notion.com"]}
```

Callers whose domains are unknown beforehand use `"type": "unrestricted"`.